**Which people need to be lined up before an enterprise agent build starts, per Anthropic?**

The "people" item in the readiness checkpoint used by Anthropic's forward deployed engineering (FDE) team lists five needs, to be in place or given a firm date. They are a business DRI (directly responsible individual) with the authority to settle disputed cases, subject matter experts (SMEs) with dedicated weekly time for review, an engineer who can build and deploy the connectors, an executive sponsor who can unblock, and teams that are ready to adopt the new ways of working. The FDE team's reasoning on the last point is that even a strong agent will have little impact if the organization is not ready to change its ways of working.